**Q: Leadership wants more than a demographic breakdown of current staff this year. What diversity measures does the people-report skill in Anthropic's human-resources plugin actually list?**

It lists four. The first is representation by level, team, and function, which is the breakdown of current staff you already have in mind. The second is pipeline diversity, which the skill describes as the hiring funnel by demographic. The third is promotion rates by group, and the fourth is pay equity analysis. The people-report skill, published in Anthropic's knowledge-work-plugins repository, also names demographics as a helpful data field for diversity reports, if you have that data available.